**Q: I'd like to dump Zoom screen share frames to disk so I can look at them later. How does the Windows example do that, and when does the file get closed?**

The example delegate for the Zoom Meeting SDK, in the partner-built Zoom plugin (Anthropic's knowledge-work-plugins repository), opens a `std::ofstream` named `m_outputFile` in `std::ios::binary` mode. For each frame, when file output is enabled, it writes the Y, U and V planes in that order:

```cpp
m_outputFile.write(yBuffer, ySize);
m_outputFile.write(uBuffer, uvSize);
m_outputFile.write(vBuffer, uvSize);
```

Here `ySize` is width * height and `uvSize` is (width/2) * (height/2). The delegate closes the file through `disableFileOutput()`, which it calls both in `onRendererBeDestroyed()` and in its destructor.